`bearerTokenType` is an enum in the `inferenceIdpOidc` object of Claude Desktop on 3P (since version 2.7032.0) that chooses which token the app sends as the Bearer credential. The default, `id_token`, sends an ID token whose audience (`aud`) is the object's `clientId`. The other value, `access_token`, is for a gateway, proxy, or server that validates as an OAuth resource server, and the access token's audience must be that gateway, proxy, or server. With Microsoft Entra ID the scopes decide the audience, so the server's API scope, such as `api://<server-app-id>/.default`, belongs in `scopes`.